On a sticky note above her monitor, Priyanka has written "ask for tests, lint, types." She is a solo developer building a booking site with Claude Code, and on busy days she still forgets to put the request in her prompt. Those are the days when broken code slips through.

Hooks in Claude Code replace the sticky note. Test, lint and type checks wired as hooks fire on every run, whether or not she remembers to ask for them.

Two hooks cover her list. A stop hook runs her tests and refuses to end the turn on a failure. A post-tool-use hook lints and type checks after every edit. When either one exits with `exit 2`, the failure goes straight back to Claude, which reads it and fixes it.